A shell used for `org:admin` work on Anthropic's Admin API holds an elevated token and, if `ANTHROPIC_BASE_URL` was cleared for the session, skips its usual proxy or gateway. To undo this, drop the token and reactivate the `ant` CLI profile that was marked before the login, picking a different profile when none or `admin` had the mark. Then set `ANTHROPIC_BASE_URL` back or close the shell. If no other profile exists, replace the activation with `env -u ANTHROPIC_BASE_URL ant auth logout --all`, which deletes all profiles and credentials.

```bash
unset ANTHROPIC_AUTH_TOKEN
ant profile activate <previous-profile>
```